**Some files in our pipeline are garbage, and Claude politely writes a long apology for each one. We pay for those tokens. Any trick?**

Use a stop sequence as an early exit. A stop sequence is a string you register with a Claude API request so that generation ends when the model produces it. Choose a sentinel such as `<CANNOT_REVIEW>`, register it as a stop sequence, and tell the model in the prompt when to emit it:

```text
If you cannot review this file, output <CANNOT_REVIEW> and nothing else.
```

On an unusable file, Claude emits the sentinel and stops there instead of spending output tokens on an explanation. The exit depends on the content, which a `max_tokens` cap can't do, since the model never sees that value.